**Removing a plugin catalog at one level only**

A consultant finishing a client engagement had added the client's plugin catalog to Claude Code at the project level. His setup script stated a level for every add and install step, and he wanted the cleanup script to be equally explicit when removing the catalog.

These catalogs are plugin marketplaces, and the level is the scope. Claude Code 2.1.152 (May 27, 2026) made `claude plugin marketplace remove` accept `--scope user|project|local`. The change brought it in line with `marketplace add`, `install` and `uninstall`. The consultant passes one of the three values, `user`, `project` or `local`, and for this cleanup he adds `--scope project` to his `claude plugin marketplace remove` command.